**The `image` content block**

An `image` block is how the Claude Messages API takes visual input, a capability called vision. The block has `"type": "image"` and sits in the `content` array of a `user` message. Claude reads the picture along with any text in the request, so a `text` block in that same array is a natural place for the question. This JSON `user` message pairs the two:

```json
{
  "role": "user",
  "content": [
    {
      "type": "image",
      "source": {
        "type": "url",
        "url": "https://platform.claude.com/docs/images/vision-example.jpg"
      }
    },
    {"type": "text", "text": "What is in the above image?"}
  ]
}
```